**I'm new to Zoom Contact Center. Do an app and a web embed follow the same lifecycle, so that I can reuse one setup for both?**

They don't. According to the Contact Center Web preflight runbook in the partner-built Zoom plugin (in Anthropic's knowledge-work-plugins repository), the Contact Center app path and the web embed path have different lifecycle rules. The runbook's first check is to confirm the integration surface, meaning the channel target and the integration mode for Web, so you establish which path applies before anything else. For mobile SDKs, the same check adds two items to verify: the native service lifecycle and the order in which listeners are registered.